**Why a term with frequency 1 outweighs a term with frequency 5**

Take the query "a INC-2023-Q4-011" from Anthropic's Claude with Google Cloud's Vertex AI course. The incident ID, at frequency 1, is scored as highly important. The word "a", at frequency 5, is scored low. An uncommon identifier matters far more to a search than everyday words like "a" or "the", and that idea is the key insight behind BM25, the lexical search algorithm popular in retrieval-augmented generation (RAG) pipelines.